Changes to a plugin itself and a user's choice to switch it on are different events in the Claude API's `GET /v1/compliance/activities` feed. Turning a plugin on for one's account yields `claude_plugin_enabled`, and turning it off yields `claude_plugin_disabled`. A new plugin is logged as `claude_plugin_created`, a new version as `claude_plugin_version_created`, an update as `claude_plugin_updated`, a replacement as `claude_plugin_replaced`, and a deletion as `claude_plugin_deleted`.